After running the packing step on a plan, a QA engineer sees two kinds of message and wonders which ones actually block the output. In the html-plan plugin (anthropics/claude-plugins-community), `pack.mjs` lints every block with the same parsers the browser uses, and it also lints the shape of the plan's tree of claims.

The two kinds of message carry different weight. Errors stop the write, so no packed file appears until they are fixed. One example is a block whose source text is not inside `<script type="text/plain">`: the first stray `<` cuts the block short and pack reports an error. Warnings are budgets for words and for phone width. The html-plan blocks reference says to fix them or accept them knowingly.

The command accepts a `--lint-only` flag:

```
node runtime/pack.mjs plan.html --lint-only
```